**I've been told a good MCP tool has to handle every exception that could ever occur. That list feels endless. Is it really required?**

No. An MCP tool doesn't need to catch every possible exception. Catch the ones you expect, such as a lost connection or a timeout, and replace each with an error message you wrote. With version 2 of the MCP Python SDK, that means intercepting the exception in a `try`/`except` block and raising a `ToolError`, which sends your text to Claude. A room-booking tool that loses its connection might say: "The booking API isn't responding. Tell the staff member to try again later."

Exceptions you didn't anticipate aren't lost. The SDK writes them to your MCP server's log, where you can track down the cause.